**Q: I asked Claude on a PR to tweak one of my GitHub Actions workflow files and it wouldn't. I'm guessing that's deliberate, for security, and not a bug?**

A: Your guess is correct. The GitHub App for Claude, which the Claude Code GitHub Action (anthropics/claude-code-action) uses by default, doesn't have workflow write access, and that is for security reasons. Without that access, Claude can't modify CI/CD configurations in ways that could have unintended consequences.

The restriction isn't described as permanent. The action's FAQ says of it, "This is something we may reconsider in the future."